Server-managed settings in Claude Code, available to Claude for Teams and Claude for Enterprise customers, are delivered only when the client can connect to `api.anthropic.com` and uses an eligible credential. Four qualify: a Team or Enterprise OAuth login, an OAuth token supplied in `CLAUDE_CODE_OAUTH_TOKEN`, a directly configured API key, and a `user_oauth` Anthropic profile. The profile option requires v2.1.257 or later and doesn't qualify if it sets a `base_url` other than the Anthropic API. Keys returned by an `apiKeyHelper` script and Workload Identity Federation credentials don't trigger the settings fetch.